**Q: Our staging release works locally after I confirm the hook's prompt, but Claude Code refuses the same call in CI. Why?**

Nobody can answer a hook's ask in a non-interactive run, so Claude Code denies the call. A release gate handles this by allowing staging from the pipeline on main, where the approved merge is the approval:

```bash
mcp__deploy-staging__release)
  [ "$GITHUB_REF" = "refs/heads/main" ] && decide allow "pipeline release from main"
  decide ask "This ships $version to staging. Approve only if you own this release." ;;
```

This is one branch of the script's `case` on the tool name. `decide` is the script's own helper that prints the allow, ask, or deny decision and exits 0. An engineer could set `GITHUB_REF` by hand in their session, but that skips only the prompt they would have answered themselves.